Anthropic's front-end design skill is the example Vercel's Andrew Qu used to show how people personalize agent skills installed from skills.sh, the registry he built. According to Qu, people pull the original into their own repo and modify it for the libraries they use. The skill talks about composing CSS classes, but some people prefer Tailwind, so they remove that part and substitute how they compose classes in Tailwind. The result is a personalized skill built on the best practices of the original version.